**Our database migrations must stay untouched. What's the reliable way to keep Claude Code out of that folder?**

Combine a hook with a deny rule. First, create a `PreToolUse` hook, which runs before a tool call, that exits with code 2 for any path under `migrations/`. You don't need to write it by hand. Give Claude this prompt:

```text
write a hook that blocks edits to the migrations folder
```

Afterward, open `/hooks` to check the result. Second, add the deny rule `Edit(./migrations/**)` to your permission rules, which extends the block to edits made by some shell commands. Note the word "some": it doesn't cover every one. Writing `Don't touch the migrations folder` only in `CLAUDE.md` leaves it as a guideline that Claude may decide doesn't apply.